Duplicate records and missing CRM fields are two of the problems that a HubSpot data audit looks for. Alongside them, an audit can review contacts, companies, deal associations and owners. All six items make up the listed scope of one Agent Skill in HubSpot Skills - Automations.app, a Claude marketplace plugin, and that skill is named hubspot-crm-data-quality.